A text diff between two logged requests lights up on nearly every line, and the developer of a wine-pairing assistant can't tell which change matters. The app serializes its first call to Claude compactly and pretty-prints the retry with sorted keys. The retry fails with an error saying the body doesn't match the original refused request.

This check belongs to fallback credit, the Claude Platform beta (`fallback-credit-2026-07-01`) whose token lets a refused request be retried on another model without paying twice to cache the conversation. Key order and whitespace don't matter to the match, so that noise can be ignored.

Log both bodies and both `anthropic-beta` headers, then compare actual values. The headers deserve as much attention as the bodies: a beta on only one request can fail the match with the same message as a body difference. Check also that the code didn't remove thinking blocks.